**Fixing a tool's description halfway through a session**

A developer notices that a search tool's description is misleading while a long Claude conversation is already cached. Rewriting the entry in the `tools` array would invalidate the entire prompt cache. On a model that supports mid-conversation system messages, the corrected definition can be appended in a `{"role": "system"}` message instead, and a brand-new tool can be introduced the same way. The carrier is the `tool_addition` block. It works only with the `inline-tools-2026-09-15` beta header on a platform accepting it, and it does not avoid a cache miss in every case.